`get_session_messages()` is one of the Claude Agent SDK's session management functions, available in the Python package `claude-agent-sdk` from v0.1.51. It reconstructs the message chain of a stored session (a past conversation saved as a JSONL transcript) and returns the user and assistant turns in order. An app can use it to show an old conversation in its UI without spawning the agent.